**For Managed Agents I assumed fast mode is a top-level request flag and works with any fast-capable model. Right?**

Both assumptions need adjusting. In Managed Agents, `speed: "fast"` goes on the agent's model object. Setting it on the request is how the Messages API opts in.

Model coverage is also narrower. Fast mode, which raises output tokens per second at premium pricing, is listed in Managed Agents for Opus models only:

- On the Claude API, Claude Opus 5.5 is available and Claude Opus 5 is in research preview. Access for Claude Opus 5 goes through your account manager.
- On Claude Models on Google Cloud (Anthropic managed), Claude Opus 5.6 and Claude Opus 5.5 are both available.

Claude Fable 5.2 and Claude Mythos 5.2 have fast mode listed through the Messages API but not through Managed Agents.